Earlier reasoning usually doesn't carry over when a refused Claude API request moves to a different model. The first model's thinking is, in most cases, unreadable to the model that takes over. This limit is one of the considerations for refusal fallback, the practice of resending a request to another model after it comes back with `stop_reason` set to `refusal`.